**When the `mcp__memory` entry takes effect in running sessions**

The `mcp__memory` entry in `disabledBuiltinTools`, which turns memory off for everyone in Claude Desktop on third-party (3P), reaches running work at a time that depends on the app version. In Claude Desktop 20.24353.0 or later, once the app applies the entry, it counts even in a turn that is under way, apart from a command or an upload that Claude had already begun. In earlier versions, a session that started before the entry was added follows it only the next time that session starts.